To reduce internal tags such as `<thinking>` in response text while keeping thinking off, check the prompt for wording that asks the model not to think, and take it out. That wording raises the chance of the tags appearing. On the Claude API this holds for Claude Opus 5 with the thinking type `"disabled"`, and also for Claude Sonnet 5.5, whose way to turn thinking off is the type `"between_tools"`.